**`${CLAUDE_SKILL_DIR}` and `${CLAUDE_PROJECT_DIR}` in injected skill commands**

`${CLAUDE_SKILL_DIR}` and `${CLAUDE_PROJECT_DIR}` are for paths in a Claude Code skill's injected commands that must resolve the same way every time. They are needed because Claude Code runs each `` !`<command>` `` placeholder in the session shell's current working directory, and that directory moves whenever Claude runs `cd`.

```markdown
!`cat ${CLAUDE_SKILL_DIR}/notes.md`
```

A bare relative path such as `notes.md` would depend on where the shell happened to be at the moment of invocation.